Last month, the systems lead at a game studio shut one tool out of the studio's Claude organization. The team has since changed its mind about it, and she now wants a different tool shut out instead. Can she make both changes from code?

She can, using the connector endpoints of the Claude Admin API. They let admins set blocks on connectors and remove them. She removes the block on the first connector and sets one on the second. Both changes are writes, which need the `write:connector_requests` scope. A block can also come from a denial, since an admin who denies a connector request chooses whether the denial also blocks the connector.

Anthropic announced these endpoints on December 9, 2026, in beta on Enterprise plans. HIPAA organizations aren't included.